Three values are sitting in variables in a dance-studio booking backend: a session ID, a repository resource ID and a fresh GitHub token. The Java developer knows that the token must be swapped on the agent's session but is unsure which value goes where.

For Claude Managed Agents, the Anthropic Java SDK splits them between two arguments of the beta call `client.beta().sessions().resources().update(...)`. The first argument is the ID of the resource, meaning the GitHub repository mounted on the session. The second is a `ResourceUpdateParams` object, which holds the other two values through `.sessionId(...)` and `.authorizationToken(...)`.

```java
import com.anthropic.models.beta.sessions.resources.ResourceUpdateParams;

var params = ResourceUpdateParams.builder()
    .sessionId(session.id())
    .authorizationToken("ghp_your_new_github_token")
    .build();

client.beta().sessions().resources().update(repoResourceId, params);
```

The class lives in the `com.anthropic.models.beta.sessions.resources` package, one level below the `sessions` package.